**Q: I tried inviting Claude from inside the thread where I needed it, and Slack said "/invite is not supported in threads. Sorry!" Does that mean Claude Tag can't join?**

No, it only means the command went in the wrong box. Slack rejects `/invite` inside thread replies. Go to the channel's main message box and type:

```
/invite @Claude
```

When it works, Slack posts "Claude was added to #channel", or tells you Claude "is already in this channel". Either message confirms that Claude is a member. Mention `@Claude` again after that, and if Claude Tag is turned on for the channel, it reacts and replies.